Henrik's firm set up its Managed Agents environment as `self_hosted`. The agent asks to use one of its tools, and nothing comes back, because his code expected the server to do the work.

On `self_hosted` environments, sandbox-routed tools are executed by the client rather than the server. In this beta part of the Claude API, Henrik's program runs the tool and sends a `user.tool_result` event, which provides the result of an agent-toolset tool execution. Its `tool_use_id` is the id of the `agent.tool_use` event being answered. He runs a call only if its `evaluated_permission` is `allow`, or after a `user.tool_confirmation` allows it.

The event is valid only on `self_hosted` environments, so his colleague's sessions in any other kind of environment should not send it. To review past results, Henrik lists them:

```
GET /v1/sessions/{session_id}/events?types[]=user.tool_result
```